**I've seen one GitHub Actions example for Claude federation that uses curl and another that uses `core.getIDToken`. Which is the correct one?**

Both are correct, because they expose the same capability. Each fetches GitHub's OIDC identity token for Workload Identity Federation with the audience `https://api.anthropic.com` and writes the JWT to `/tmp/gha-jwt`. Either way the job needs `id-token: write`, so choose by language preference.

A shell step calls the runner's request URL:

```yaml
- name: Fetch GitHub OIDC token
  run: |
    curl -sS -H "Authorization: Bearer $ACTIONS_ID_TOKEN_REQUEST_TOKEN" \
      "$ACTIONS_ID_TOKEN_REQUEST_URL&audience=https://api.anthropic.com" \
      | jq -r .value > /tmp/gha-jwt
```

A JavaScript step uses `actions/github-script@v8`:

```yaml
- name: Fetch GitHub OIDC token
  uses: actions/github-script@v8
  with:
    script: |
      const fs = require('fs');
      const token = await core.getIDToken('https://api.anthropic.com');
      fs.writeFileSync('/tmp/gha-jwt', token);
```